**Keeping a conversation going during a twelve-minute build**

Priya maintains a large front-end project, and a full production build takes about twelve minutes. She wants to keep asking Claude Code about a CSS bug in the meantime, rather than watch a progress bar.

Background Bash commands in Claude Code are made for this. When Claude Code runs a command in the background, it starts the command asynchronously and immediately returns a background task ID. Each ID is unique and is used to track the task and retrieve its output. Claude Code can respond to Priya's new prompts while the build keeps executing.

The build's output is written to a file, and Claude retrieves it with the Read tool. Priya can ask Claude Code to run the build in the background, work through the CSS problem, and then ask Claude to read the build output.